**Some relatives want a link to the recipe and my aunt wants it on paper. What should I ask Claude for?**

Ask for both formats, because Claude can create the same content in multiple formats depending on how you will use it.

For the relatives who want a link, request an HTML artifact, which is a digital version that you share and then send the link to. Whether and how you can share an artifact depends on your Claude plan, so check that before promising everyone a link.

For your aunt, request a PDF. That is the format to ask for when something needs to be printed or downloaded.